Missed todos and suggestions for new memories are the two results of a deep scan offered by Productivity, a plugin in the Claude marketplace. That scan goes through the user's email, calendar, and chat. Plain `/update` is meant for quick triage of stale items and memory gap checks, so a user wanting the deep scan adds the `--comprehensive` flag:

```
/update --comprehensive
```